Three listener types appear for the Zoom Contact Center Android SDK in the Android Reference Map that comes with the Zoom plugin for Claude, found under `partner-built` in anthropics/knowledge-work-plugins. By name, one refers to the service, one to chat and one to video. Each starts with `ZoomCC` and ends with `Listener`, and the map spells them as follows:

```
ZoomCCServiceListener
ZoomCCChatListener
ZoomCCVideoListener
```